Hana manages mobile engineering for a real-estate agency that ships separate phone apps, one for Android and one for iPhone. Agents will give live walk-throughs of homes, and the screens have to carry the agency's own design. She needs to brief each team on what to read.

Her answer is in the Zoom plugin for Claude, whose `build-zoom-video-sdk-app` skill is a reference for Zoom Video SDK, where the developer builds the interface. The skill describes both phone SDKs as native mobile custom UI, then notes a different emphasis for each. The Android Video SDK entry highlights tokenized sessions, and the iOS Video SDK entry highlights a delegate-driven lifecycle.

Hana can send the Android team to `android/SKILL.md` and the iPhone team to `ios/SKILL.md`. Both files are linked from the skill under `partner-built/zoom-plugin/skills/video-sdk/`.